Suppose one application sends Claude Opus 4.7 three kinds of requests. Advanced requests that need intelligence without runaway token use go to the level that often balances quality and token efficiency best, which is `high`. Everyday requests that need good results for less money go to `medium`. Short, tightly scoped requests go to the efficient setting, `low`, and if one of them has multiple sections, the prompt should include an explicit checklist. All three values belong to the effort parameter, the token-spending control that the Messages API accepts as `output_config.effort`.